Before approving a speed-up for the company's onboarding assistant, Rashid, a training manager, asks his developer one thing. If the long employee handbook is stored and reused between questions, will new hires get worse answers?

The change under discussion is prompt caching in the Claude API, which stores prompt context so that later requests can reuse it. The developer adds `"cache_control": {"type": "ephemeral"}` to the system text block holding the handbook and to the newest user message. The first request creates the cache, and later requests read from it.

The Claude Cookbook prompt caching tutorial (August 14, 2024, run on `claude-sonnet-4-5`) ran a four-turn conversation about Pride and Prejudice with the roughly 187,000-token book cached. It reported that the answers kept the same level of quality after the initial cache setup, when the prompt was read from the cache. That report covered this one conversation on that model.